A grant writer for a small charity keeps a text file holding the organization's mission, its programs, and notes on how proposals should read. At the start of each new conversation with Claude, he copies the whole file and pastes it in. On days he forgets, the drafts come back generic.

What he is rebuilding by hand is reusable context, meaning background that Claude can draw on more than once. Claude has two features for this: Projects and Skills. Both are used to give Claude reusable context, which makes them the ones to learn in place of the copy-and-paste routine. Claude 101 on Claude Academy teaches how to use Projects and Skills, after its lessons on first conversations and prompting. The course is open to a Claude account on any plan.